After Claude ends an agentic turn because its token allowance is used up, a client might send `{ "role": "user", "content": "Continue." }`. The message holds no tool results, so the Claude API treats it as the start of a new turn with a fresh allowance. At present, earlier turns' history that is still in the context is counted by the countdown anyway. This is the turn rule for the beta task budgets feature.